**Q: I was under the impression that Claude Agent SDK checkpointing is all or nothing, back to the original files. Can I offer users a list of points to pick from?**

You can. Each prompt that starts a turn is its own checkpoint, and the "multiple restore points" pattern collects every checkpoint UUID in an array along with metadata such as a description and timestamp. Once the session completes, resume it and rewind to whichever entry is chosen, using `rewindFiles()` (TypeScript) or `rewind_files()` (Python). A TypeScript record might be:

```typescript
interface Checkpoint {
  id: string;
  description: string;
  timestamp: Date;
}
```

Capture the session ID as well, since rewinding after the stream ends requires it, and set `replay-user-messages` so that the UUIDs appear in the stream.